**Worked example: from an at-risk account to a scheduled agent with Cora**

Suppose an account manager has connected Cora, a plugin from the Claude Marketplace, and has a customer meeting ahead. The steps below use the capabilities that Cora's listing describes.

*Step 1: ask about risk.* In Claude, the manager asks which accounts are at risk this quarter and what to do about them. Cora's listing says that such a query rests on the whole relationship with a customer, not on what a single system shows. The reason it gives is the Account Brain, the part of Cora that keeps persistent memory spanning Slack, calls, product usage, support tickets and the CRM (customer relationship management system).

*Step 2: prepare materials.* For one of the accounts in the answer, the manager requests an account brief and a prep doc. Cora generates both from live data, as it also does for dashboards and for QBR (quarterly business review) summaries.

*Step 3: act on the result.* Once the meeting is over, the manager uses the plugin to update the CRM, send the customer an email, send a Slack message to a colleague and assign a task.

*Step 4: automate.* To avoid repeating the work by hand, the manager builds a Cora agent and schedules it. Cora's listing describes these agents as ones that "watch for signals and run the work themselves."